**Worked example: a budget review with the Abacum plugin for Claude**

Suppose a finance analyst is preparing a review and has the Abacum plugin available in Claude. The plugin's marketplace listing names three uses, and the review can follow them in order. The listing gives tool names without describing them, so the pairings below rest on the names alone and are not a documented call sequence.

**Step 1: track performance against budget.** The analyst asks, "How are actuals tracking against budget?" Of the plugin's 24 tools, all prefixed `abacum_`, the ones named for general data and queries are `abacum_search`, `abacum_describe_data`, `abacum_list_tables`, `abacum_get_datasets`, `abacum_describe_dataset`, `abacum_execute_sql` and `abacum_unload_tables`. Three more refer to spaces: `abacum_list_spaces`, `abacum_list_space_tables` and `abacum_get_space_table`.

**Step 2: see the variance behind what moved.** Variance is the gap between two figures, such as budget and actual. The analyst asks, "What moved, and what is the variance behind it?" The tool whose name matches is `abacum_get_variance_analysis`. A follow-up about how a number is built points to the names `abacum_get_models`, `abacum_get_model_logic` and `abacum_get_variables`.

**Step 3: compare scenarios.** A scenario is an alternative version of a plan. The analyst asks Claude to set two of them side by side, and the related tool name is `abacum_get_scenarios`.

Abacum's listing says that all three activities use the same numbers the team plans on. It also states that Claude can reach only what the analyst's own Abacum user is able to see, which bounds every answer in the review.